**Getting a tool argument into an HTTP header in MCP**

A server author may want one of a tool's arguments to be visible as an HTTP header, so that load balancers and gateways can route or inspect the call without parsing the body. Model Context Protocol (MCP) revision 2026-07-28 allows this on Streamable HTTP through headers of the form `Mcp-Param-{name}`. The server chooses the `{name}` part by annotating the parameter's schema within the tool's `inputSchema`, and the optional property it uses is `x-mcp-header`. Writing `"x-mcp-header": "Region"` on a parameter yields a header such as:

```http
Mcp-Param-Region: us-west1
```